A teacher building an automated maths-tutoring test notices that a model lost points for scoring exactly the target it was told to reach. On another item, a model that skipped the requested working still got full marks.

This is the kind of mismatch the eval-audit-and-sweep skill's audit checklist, from Anthropic's cwc-workshops repository, calls prompt-grader agreement. It tells Claude to read a few prompt/grader pairs side by side and confirm that the grader, the function that scores outputs, rewards what the prompt requests. Two common drifts are a prompt that says "reach at least threshold X" paired with a grader that passes only on strictly exceeding X, and a prompt asking for an explanation paired with a grader that checks only the final number. Such drift mismeasures, and it also penalises models that follow instructions while rewarding those that ignore them.